No hints, no encouragement, no opinions about the problem, no deadlines and no summaries of results may be added to what a judge or worker subagent is sent. The orchestrating session fills in the placeholders and changes nothing else: DIR becomes the absolute path of the run directory, and each {bracketed} slot gets its named value. Everything else in the brief or prompt goes out word for word. This is a standing rule of `/math-proof:siege`, the multi-agent skill of the math-proof plugin for Claude Code.